One specific model has to be reachable before a self-hosted Claude Managed Agents server can run risk detection, its feature for reviewing agents for risks. The test is whether the server's own inference credential is able to call that model at your inference provider. The model is Claude Haiku 5.5, and its identifier is `claude-haiku-5-5`.